The release workflow in `.github/workflows/publish.yml` for the Claude Agent SDK for Python creates a release branch with version updates and opens a pull request (PR) to main. That PR updates the version in `pyproject.toml`, updates `src/claude_agent_sdk/_version.py`, writes the bundled Claude Code CLI version to `src/claude_agent_sdk/_cli_version.py`, and includes an auto-generated `CHANGELOG.md` entry. Reviewing and merging the PR updates main with the new version information.